Exploring a codebase without flooding the main session's context, removing needless complexity once the main agent is finished, and running an app to check how it behaves are all jobs that come up repeatedly in Claude Code work. Each can be handed to a subagent, a helper with a context window and tool limits of its own. In Anthropic's AI-native SDLC playbook of August 21, 2026, these three jobs go respectively to a researcher, a code simplifier and a verifier.